# Reader question: can my GitHub Actions workflow run `ant auth login`?

**Question.** My workflow archives unused workspaces through the Claude Admin API with a handful of `ant` commands. On my laptop I log in with `ant auth login` and export the token. Can the workflow do likewise?

**Answer.** It should not. Interactive login followed by exporting a short-lived token is the route for a person at a terminal. Automated workloads obtain their `org:admin` OAuth credential through a federation rule, which allows the workload to exchange an identity token (a JWT) for an access token.

Start with the rule. Its `oauth_scope` is `org:admin`, and it targets a service account with `organization_role` set to `admin`. Ask a person to create it in the Claude Console; this one rule must be made by a human there.

Next, account for how GitHub Actions tokens behave. They include a `jti` claim, and by default a JWT with that claim is accepted a single time. If the workflow points `ANTHROPIC_IDENTITY_TOKEN_FILE` at a JWT, it has to overwrite the file with a fresh token before each process starts and before each refresh of the access token.

Your workflow starts several processes, one per command:

```bash
ant beta:organization:workspaces list
ant beta:organization:api-keys list
```

Under the federation environment variables, that would mean writing a new JWT between those lines. A federation profile suits this case better, since it keeps the access token between `ant` commands and spares you from fetching a new single-use JWT for every one.